`invalid_request_error` is what the Claude API returns when `max_tokens: 0`, the setting used to pre-warm the prompt cache, appears in a combination that the API rejects. There are five such combinations:

- `stream: true`
- `thinking.type: "enabled"` (extended thinking)
- `output_config.format`
- `tool_choice` set to `{"type":"tool"}` or `{"type":"any"}`
- placement inside a Message Batches request

Any single one of them is enough to make the warm-up call fail.